**When a slow tool has several outputs queued**

A long job may produce a progress update and then its final output before the application gets a chance to send either to Claude. Both go into one `tool_result` block, with a line break between the texts, and the block takes the `status` that belongs to the most recent output. The exception is the initial running result that made the call async, which must not absorb later output. This joining follows from a Claude API async tools limit: each `user` message carries just one result per call.